# Design note: network scope for a graded research job on Claude Managed Agents

**Context.** Our TypeScript service uses the beta Managed Agents API to produce a competitor report. The deliverable is one file, so sessions start with `user.define_outcome` and not `user.message`. With an outcome, the harness compares each iteration with our rubric and the agent reworks the report until it passes.

**Rubric.** We send it as `rubric: { type: "text", content: ... }`, where the content is a Markdown list of checkable criteria. Ours requires a single `report.md` in `/mnt/session/outputs/`, a source URL for every claim, a summary table with one row per competitor, and no leftover placeholder text, TODOs or empty sections. The report draws on live pages, so `web_search` and `web_fetch` are enabled on the agent.

**Option A: `limited` networking.** The web tools can reach only hosts named in `allowed_hosts`. With none named, they return no page or search result. We would list every site the job reads, accepting that each listed host is also accessible from the sandbox.

**Option B: `unrestricted` networking.** This is the alternative when the sites cannot be listed in advance. It grants full egress, meaning outbound network access, to the whole sandbox and not just to the two web tools. Under this mode, secrets and sensitive files must stay out of the sandbox.

**Decision.** The competitors are known, so we use `limited` and list their sites. If a user's job has no predictable site list, we offer `unrestricted` with the egress warning and leave the choice to that user.